**Q: When a Clinical Trial Forecast report gets shortened, how does Claude decide which topics deserve the space?**

A: Words are allocated by load. The `condense_part.md` prompt in Anthropic's Clinical Trial Forecast skill (anthropics/life-sciences on GitHub) supplies a ranking of where the forecast's uncertainty sits:

```
Where the forecast's uncertainty sits (allocate the words by load):
{{load_bearing}}
```

A load-bearing step is one whose parameters top that ranking. The idea runs through the cutting rules. Tables and figures that ground load-bearing steps are kept untouched in substance, a Summary part loses its lower-load bullets or sentences, and any final trimming of subsections is done in proportion to their load.